**Deploying Claude Desktop on Windows VDI: base image and user data**

A Windows virtual desktop (VDI) deployment of Claude Desktop has two parts. For the base image, an administrator runs the provisioning command with administrator rights, which adds the MSIX package to the image; the command is given in [Deploy Claude Desktop for Windows](https://support.claude.com/en/articles/12622703-deploy-claude-desktop-for-windows). For user data, each user's Windows profile has to be persisted when the virtual desktops are non-persistent.